**`claude --resume <name>` and `/resume <name>`**

These two Claude Code commands resume a session (a saved conversation) by its name. The first runs from the shell, and the second runs inside an active session. Name resolution covers the current repository and its git worktrees. Both forms look for an exact match, and when they find one they resume it directly, including when the session lives in a worktree other than the current one.

```bash
claude --resume auth-refactor
```

```text
/resume auth-refactor
```